Five minutes is all the time your back end has, after a customer approves a Linked billing app, to trade the callback's result for a connection ID and OAuth tokens. That limit is the lifetime of the authorization code, and it is the reason to run the code exchange as soon as the callback passes its checks. Have the client assertion ready, along with the stored PKCE code verifier and the same redirect URI that went into your pushed authorization request. Linked billing belongs to Claude Platform OAuth, a beta service.